`claude plugin tag --push` creates a release tag for a Claude Code plugin and pushes it. Run it from the plugin directory, with an `origin` remote configured to receive the tag:

```bash
claude plugin tag --push
```

You don't supply the tag name, because the command builds it from the plugin's manifest. Adding `--dry-run` shows what the command plans to do and creates nothing.